Two founders run a self-funded app, and their tiny help team wakes up each morning to a queue of simple questions that arrived overnight. They cannot staff every hour, and they ask what a company of their kind has done about it.

Anthropic's case study of Lindy, whose AI agents are powered by Claude, describes a similar customer. A bootstrapped productivity tool used Lindy to provide 24/7 first-line support, meaning the first response a customer gets. Its AI agent resolved over 70% of routine tickets. With that load handled, the company's support team could focus on product feedback, customer success initiatives and sensitive situations that need human involvement. The figure refers to routine tickets at that one customer, not to all tickets.